# Questions and answers: Anthropic's Education team and its student options

**Does Anthropic have a team that academic institutions can contact?**
Yes. Anthropic has an Education team, and academic institutions are invited to get in touch with it.

**Where can an institution reach that team?**
The route is the education-plan contact page on claude.com. Its address is https://claude.com/contact-sales/education-plan, and it carries the title "Contact Anthropic’s Education team".

**What is the stated purpose of making contact?**
Anthropic presents the conversation as a way for an institution to learn more about its academic partnerships. In the company's words, visitors can connect "to learn more about how Anthropic partners with academic institutions".

**Is there anything on the same page for students?**
Students have their own short list, introduced by the words "For students:". It names two roles, Claude Campus Ambassador and Student Builder.

**How does a student pursue each role?**
Anthropic uses a different verb for each one. A student applies to be a Claude Campus Ambassador, and a student signs up to be a Student Builder.

**Who, then, is each part of the page for?**
The invitation to connect with the Education team concerns partnerships between Anthropic and academic institutions. The Claude Campus Ambassador application and the Student Builder sign-up are the two options that the page directs at students.